`claude_tag_daily_active_user_count`, `claude_tag_weekly_active_user_count` and `claude_tag_monthly_active_user_count` are nullable in the Claude API's Get Activity Summaries response (`GET /v1/organizations/analytics/summaries`, Claude Enterprise plan, `read:analytics` scope). They are null in three cases: the day has no measured value, Claude Tag data cannot be read for the request, or the response is scoped to an RBAC (role-based access control) group with `filter[]=rbac_group_id:{id}`. The group case arises because these fields count Slack users, and a Slack user without a linked Claude account belongs to no group.